**Q: I'm fairly new to Python and a bit nervous about breaking something. How much code will I have to change in the guided demo of Anthropic's Agent SDK workshop?**

Very little. In `01-guided-demo` of the `anthropics/agent-sdk-workshop` repository, the only file you edit is `config.py`. It holds three boolean (on/off) switches:

- `ENABLE_TOOLS` lets the agent look things up.
- `ENABLE_SUBAGENTS` has it delegate to specialists.
- `ENABLE_MEMORY` lets it remember between runs.

Flip them one at a time, running `./workshop demo` from the repository root after each change. The same file also contains stretch goals. Everything else is left unchanged: you read `agent.py`, and you peek at `tools.py`, `subagents.py` and `memory.py` when their stages arrive.